If a Bash command reaches for a location outside the allowed directories, a permission callback in the Python Agent SDK can see which file path set off the request: it is in `blocked_path`, a field filled in when a path is applicable. If a PreToolUse hook returned `"ask"`, the hook's `permissionDecisionReason` travels on to the callback as `decision_reason`, the explanation of why the request arose. Both are optional strings on `ToolPermissionContext`.

```python
async def can_use_tool(tool_name, input_data, context):
    if context.blocked_path:
        return PermissionResultDeny(message=f"Not allowed: {context.blocked_path}")
    print(context.decision_reason)
    return PermissionResultAllow()
```